**The tool result said "Shell restarted." Did the orchestration mode example really restart something?**

Nothing was restarted. In Anthropic's Python orchestration mode example for the Claude API, `handle_bash_block` simply returns that string:

```python
if block.input.get("restart") is True:
    return "Shell restarted.", False
```

There is no ongoing shell to reset, because the example opens a fresh subshell for every call. That is a simplification made for clarity. The contract for the Anthropic-defined `bash_20250124` tool describes a persistent session, and the example does not maintain one. For a production agent, put a long-lived shell behind the tool, so that the working directory, the environment and the `restart` action all behave the way the tool is documented to behave.